Three times a week, someone from sales or partnerships posts in the marketing requests channel: can we sponsor this event, who approves a use of the logo, who owns customer stories? Priyanka, the brand manager, answers by hunting through Confluence and pasting links.

Claude Tag can answer each request in the Slack thread where it was asked. It uses a knowledge and docs connection, which links the channel to a tool such as Google Drive, Notion or Confluence. The requester tags Claude:

```text
@Claude a vendor asked us to sponsor their conference. What's our sponsorship policy, and which doc says so?
```

This works when the answer is written in the team's connected docs. For a question that no doc covers, a person on the team answers in the thread. Priyanka can confirm the connection with `@Claude what can you access from this channel?`, and an admin can add it if it is missing.